**Q: Doesn't StockPilot always go with the cheapest supplier?**

Not under the expedite rule of its reorder-policy skill, part of Anthropic's workshop materials in `anthropics/cwc-workshops`. The rule applies when `on_hand / avg_daily_sales < lead_time_days`, meaning that stock will run out before the order arrives. In that case Claude is told to pick the supplier with the shortest lead time even if it is not the cheapest, and to note "expedited" in the purchase order. The skill's worked example uses SKU-0057: 38 units on hand divided by 18.2 average daily sales gives 2.1 days of cover against a 7-day lead time, so the order is expedited.